# Troubleshooting: `ant` Sent My `@path` as Text Instead of the File

**Symptom.** A Claude Managed Agents resource created with the Anthropic `ant` CLI holds a string such as `@./prompts/researcher.txt` where the contents of the file were expected.

**Background.** `ant` swaps a string starting with `@` for the named file's contents in two places: stdin bodies and structured flag values. The causes below are cases where that swap does not happen, and their fixes point in opposite directions.

## Cause 1: the path was given to a plain scalar flag

`@path` is unreliable on scalar flags. `--system` on `beta:agents` and `--content` on `beta:memory-stores:memories` are among those that transmit it exactly as typed. Move the field into a stdin body and keep the reference in quotes:

```sh
ant beta:agents create --name "Researcher" --model '{id: claude-sonnet-5-6}' <<'YAML'
system: "@./prompts/researcher.txt"
YAML
```

## Cause 2: the field is a nullable string nested in an object

A stdin body cannot load a file into certain nullable strings inside an object. `agent.system` on `ant beta:sessions create` is an example: the path goes out as ordinary text. Here the remedy is to take the object out of stdin and supply it as a structured flag, with your agent's ID in place of the dots:

```sh
--agent '{type: agent_with_overrides, id: ..., system: "@./prompt.txt"}'
```

## The reverse problem

If `ant` treats a value as a file reference when you meant an actual at sign, escape the first character. In a stdin body or structured flag value, `\@` yields a literal leading `@`, provided the string is unquoted or single-quoted.